`/vendor-ai-review`, the vendor contract review skill in the ai-governance-legal plugin of anthropics/claude-for-legal, settles uncertainty about the size of a redline (a marked-up contract edit) with a short rule: "When in doubt, smaller." The reasoning concerns the client's trust. According to the skill, a client who gets a surgical redline trusts that the reviewer read carefully, whereas one who gets a wholesale replacement wonders whether the reviewer read at all.